**Where does trace information go in an MCP message?**

*We use OpenTelemetry everywhere else. I want a trace to continue from my MCP client into the server. Which part of the message carries it?*

Use the `_meta` field. SEP-414, a Model Context Protocol (MCP) proposal created on 2025-04-25 that reached Final status, documents the conventions for propagating OpenTelemetry (OTel) trace context in MCP, and `_meta` is the carrier for the W3C Trace Context keys. That choice came from the OTel semantic conventions for MCP, which specify `_meta` for this purpose, and the MCP C# SDK and other implementations were already doing it. Because SEP-414 is a historical record of the accepted design, check the current MCP specification for authoritative requirements.